**Claude.ai and Claude Code compared as debugging tools**

Anthropic's article "Fix software bugs faster with Claude," published October 28, 2025, presents two ways to debug with Claude. Claude.ai is a free web interface, and Claude Code is a command line tool for agentic coding, meaning that it works through multi-step tasks on its own instead of waiting for each instruction.

| | Claude.ai | Claude Code |
|---|---|---|
| Intended use | Quick error analysis, hypothesis generation and understanding stack traces | Autonomous debugging across large codebases |
| What it does | Analyzes an error message or bug description that the developer supplies | Handles multi-file investigations and implements fixes |
| Access | Any browser, desktop or mobile device | The command line |
| Requirements | No setup | npm installation, plus the Claude API or a Claude subscription |

The lighter option suits a developer who has a stack trace (the record that shows where code failed) and wants ideas about the cause. For that case, Anthropic advised visiting Claude.ai and pasting the error message, or simply describing the bug, to get instant analysis from Claude Sonnet 4.5. At the time of publication the article called Claude Sonnet 4.5 Anthropic's most intelligent model yet.

Claude Code asks for more preparation, since it must be installed through npm and needs either API access or a subscription. In return it covers work that a pasted error message cannot, such as following a problem through several files and making the fix. The article's customer example of use at this scale is Ramp, which uses Claude Code to accelerate delivery across hundreds of services.